**Turning a token usage query into a spend query**

A developer who already breaks down Claude token usage through `/v1/organizations/analytics/usage` can reuse that query's filters, dimensions, and time buckets to see spend. The sort value needs attention, because cost rows are ordered by `amount` unless `order_by` names `list_amount` or `time`. The endpoint to send the query to is `GET /v1/organizations/analytics/cost`, the other half of the Usage and Cost Analytics API, which is in beta.